Quickstarts, Courses, the Claude Cookbook, the use case guides and the Glossary are the five learning resources that the Claude Platform documentation lists. Quickstarts are deployable applications built with the Claude API, and Courses are step-by-step lessons on building with Claude. The Claude Cookbook supplies replicable code samples and implementations. The use case guides are in-depth production guides for common use cases, while the Glossary covers key terms and concepts for Claude and language models.